Halfway through a lunch-hour experiment, a QA analyst named Ruth sees a warning in her terminal and assumes she has skipped a setup step. She is using Anthropic's agent-sdk-workshop repository and has just typed this from the repo root:

```bash
./workshop breakout freeform
```

The runner is warning her that the system prompt is empty. A system prompt is the text that instructs the agent, and in the Freeform breakout, the workshop's build-your-own exercise, it is blank by design. The other breakouts come with a prompt already written, while the Freeform `config.py` starts as commented-out stubs and an empty prompt.

The warning is Ruth's cue to open `config.py` and fill it in. A minimal start is to uncomment one tool category, write a three-sentence prompt and run the same command again.